During an upgrade, a bakery chain's ordering agent got its first encryption key. The new version didn't suit the shops, so the developer brought the old Docker Compose stack back up, and its log now says `no encryption key is configured`.

In self-hosted Claude Managed Agents, the old release needs the key that was added during the upgrade. A server with a key can't use unencrypted secrets, so any that remain must be encrypted too:

1. Copy the `CMA_STORE__CREDENTIALS_ENCRYPTION_KEY` line from the new `.env` into the old `.env`.
2. Run `docker compose down` in the old Compose directory.
3. From the new Compose directory, encrypt the leftover secrets:

```bash
docker compose up --build -d cma-server
docker compose exec cma-server sh -ec '
  case "$(uname -m)" in x86_64) plat=linux_amd64 ;; aarch64) plat=linux_arm64 ;; esac
  exec "/opt/cma-server/bin/$plat/cma-server" reseal -config /etc/cma-server/config.yaml'
```

4. Redeploy the old release.